A trademark counsel at a craft brewery feels that a one-word label cannot capture how she works: gentle with hobby sellers, firm with repeat copycats. The cold-start interview of the ip-legal plugin, in the anthropics/claude-for-legal repository, follows its Aggressive, Measured or Conservative posture choice with three questions that draw out this detail.

First, when does she send a cease-and-desist? The interview asks for the trigger pattern, such as confusion-likely plus commercial harm, and adds, "I want this in your words." Second, when does she send a soft letter first, and who gets one: individuals, small commercial users, sympathetic counterparties? Third, when does she just file: against repeat infringers, against counterparties with known willingness to fight, or in situations where the clock is running? Her hobby sellers belong in the second answer and her repeat copycats in the third.